Sofia schedules a nightly job that has an agent summarize the day's error logs. Nobody watches it run, so live word-by-word output is useless to her. She wonders whether skipping it means losing information her job needs.

With the Claude Agent SDK she can leave partial messages off, which is the default. Her loop then receives every message type except `StreamEvent`, the wrapper for incremental API events. The common types she will still see are:

- `SystemMessage`, for session initialization
- `AssistantMessage`, holding complete content blocks such as text or tool calls
- `ResultMessage`, with the final result
- a compact boundary message, marking where conversation history was compacted

Her job can read the outcome from `ResultMessage` and ignore streaming entirely. If she later wants incremental output, `include_partial_messages=True` in Python or `includePartialMessages: true` in TypeScript adds `StreamEvent` messages alongside these.